Three kinds of output matter when displaying an agent turn from the Claude Messages API in Python: status notes, tool names and ordinary text. Assume the request to `claude-opus-5-5` set `thinking.display` to `"updates"` and sent the `thinking-display-updates-2026-08-18` beta.

```python
for block in response.content:
    match block.type:
        case "text":
            print(block.text)
        case "tool_use":
            print(f"Running: {block.name}")
        case "thinking" if block.thinking:
            print(f"Status: {block.thinking}")
```

Text is in `block.text`, and the tool's name is in `block.name`. The status note is in `block.thinking`, and a thinking block with text there is a progress update.